A buyer looks at a supplier's price list and asks why each piece costs less in an order of 1,000 than in an order of 100. The account manager who takes the call needs an answer he can point to. Quotes built with the quote-build skill of the Claude for Manufacturing plugin show the per-unit price at each quantity break with the setup contribution visible. Setup is the one-time cost of preparing a machine for the job, and it is the same amount divided by more units as the order grows. Showing its share at each break serves both sides: the customer can see why 1,000 is cheaper per piece than 100, and the estimator can defend the spread between the prices.